To learn whether a Claude pilot's time savings and quality gains can be repeated, a firm needs more than one data point, since a lone team's results may reflect its own skill and motivation. For that reason Anthropic advises running the pilot with two or three champion teams. Each should have a motivated lead already experimenting with AI, who is likely to surface real use cases faster, and the teams should identify those use cases themselves. The advice appears in the Claude adoption roadmap of "Claude for the financial industry."